**Q: Debugging an agent session on Claude Platform. Is there a UI that shows what it cost and which tools it used, or do I have to dump events myself?**

Open the session viewer in the Claude Console, which was redesigned on August 19, 2026. It has three main parts: a timeline minimap, a transcript grouped by model request, and an Inspector panel.

The Inspector panel answers both of your questions. It shows:

* session details and cost
* raw events
* per-tool statistics
* mounted resources
* per-thread activity

Cost appears with the session details, and tool usage is covered by the per-tool statistics. When the transcript view isn't detailed enough, the raw events are available in the same panel, so you can read them without leaving the Console.